**Plugin descriptions longer than 500 characters in Claude Enterprise**

An uploaded plugin manifest allows a description of at most 500 characters, yet an inventory tool reading the Claude Enterprise Plugins API can receive longer text. The cause is that the API can return the complete description of one of the plugin's skills in place of the manifest's. For the same reason, comparing the API's value with `.claude-plugin/plugin.json` in a downloaded version's files may show a difference. Storage sized to the manifest limit may therefore be too small for the plugin object's `description` field.